**Q: I've bought plenty of lead lists over the years. When the lead-finder skill in Anthropic's Small Business plugin falls back to web research, that's the second-rate version of the Apollo list, isn't it?**

Not according to the skill's own sourcing guide, which tells Claude directly, "Do not treat this as degraded output." The guide does concede two costs: web research without Apollo is slower, and it yields a smaller result. It adds that the quality per row is often higher, because each company on the list was actually looked at. The claim is "often" rather than always, so it describes a tendency. Apollo remains the primary path when connected, and web research is meant to produce a real list when it isn't.